A publisher's web team lets a Claude Code agent restructure hundreds of template files. Hannah, the team lead, wants to look over the result before anything touches the originals. Her workaround is duplicating the whole directory by hand and comparing the copies afterward.

An overlay filesystem fits this review step in Claude Code and Agent SDK deployments. The agent can write, yet the underlying files stay unmodified, because its changes are stored in a separate layer. Hannah then has three choices for that layer: inspect it to see what the agent did, apply it to make the edits permanent, or discard it and keep the originals as they were.

It sits between the other two options for writable locations. A `tmpfs` mount exists only in memory and is cleared when the container stops, while a dedicated volume gives fully persistent output.